Out of Python habit, Greta typed `max_turns=5` and `permission_mode="plan"` while defining a subagent, and her script crashed with a `TypeError` before it sent anything.

The cause is a naming difference inside the Python Agent SDK. `AgentDefinition`, the class that configures a subagent, uses camelCase field names such as `disallowedTools`, `permissionMode`, and `maxTurns`, because they map directly to the wire format shared with the TypeScript SDK. `ClaudeAgentOptions` uses snake_case for the equivalent top-level fields, such as `disallowed_tools` and `permission_mode`. Since `AgentDefinition` is a dataclass, a snake_case keyword raises a `TypeError` at construction time.

```python
from claude_agent_sdk import AgentDefinition, ClaudeAgentOptions

options = ClaudeAgentOptions(
    permission_mode="acceptEdits",  # snake_case here
    agents={
        "planner": AgentDefinition(
            description="Plans refactors",
            prompt="You plan refactors step by step.",
            maxTurns=5,  # camelCase here
            permissionMode="plan",
        ),
    },
)
```